A design-feedback tool has a "Disconnect" button. To be thorough, its developer sends every identifier he has for the customer in one call, and the call comes back with HTTP 400.

The revocation endpoint of Claude Platform OAuth (beta), `https://auth.claude.com/v1/oauth/revoke`, takes client authentication parameters plus exactly one target: `token`, `connection_id` (an `ocon_` ID), or `user_profile_id` (a `uprof_` ID). Most refusals are HTTP 400 with a JSON body holding `error` and `error_description`.

It returns `invalid_request` when none of the three targets is sent, when more than one is sent, when an ID is malformed, or when a credential appears in the URL query string. The developer should choose one target and put credentials in the body. A successful call returns HTTP 200 and the ended connections:

```json
{
  "revoked_connection_ids": ["ocon_01HV9Z"]
}
```